Artemis Security's increased deployment speed only works, co-founder Dan Shiebler said, "because we've invested deeply in testing infrastructure, codebase organization, and team knowledge systems that let agents ship end to end." Quoted in Anthropic's "The Claude Code guide for startups" (August 20, 2026), he described the result as a flywheel built with Claude: "structure your codebase, knowledge base, and team the right way, and every contribution compounds."